Since the shoe manufacturer activated its own encryption key, its developer has been labeling every stored item from Claude's private link to the design server as "ours." The labels include token names and the address that the connector points to.

For a Claude Enterprise MCP tunnel, customer-managed encryption keys cover less than that. The organization's key encrypts the tunnel names and the certificate authority (CA) certificates that it adds while the key is active. Anthropic's key encrypts three other items: the names of the tokens, certificate fingerprints, and connector URLs. A CA certificate and its fingerprint therefore fall under different keys. The developer should mark as "ours" only tunnel names and CA certificates added during the key's active period, and relabel token names, fingerprints and connector URLs as Anthropic's.